**Q: When I disable a Claude API telemetry destination, I can pass my own `reason` along with the state, right?**

No. A caller sets the state of a telemetry destination by `type` alone, through `TelemetryDestinationStateParams`:

```
TelemetryDestinationStateParams = TelemetryDestinationStateEnabledParams or TelemetryDestinationStateDisabledParams
```

The `reason` of a disabled state, which records why the destination is disabled, cannot be set by a caller. Only the Claude API sets it. The API uses `caller` for a destination that a caller disabled, and `sustained_failure`, `invalid_address` or `redirect` for one that it disabled automatically.